# Three Failures Compared in an MCP TypeScript SDK v2 Server

The mcp-builder skill's Node/TypeScript v2 guide, in the anthropics/skills repository, describes three failures that reach a client in different forms.

| Failure | Where it arises | What the client receives |
|---|---|---|
| Invalid arguments | Schema validation, before the handler | An `isError: true` result with a validation message |
| Thrown error | Inside the tool handler | An `isError: true` result carrying the error's `message` |
| Shared server instance | A request overlapping another | `-32603` "Internal server error" |

**Invalid arguments.** Arguments that fail a tool's input schema are stopped before the handler runs. A typical result reads `Input validation error: Invalid arguments for tool example_search_users: query: Too small: expected string to have >=2 characters`.

**Thrown errors.** Because the SDK turns anything a tool handler throws into an error result, handlers can let upstream API errors propagate. The guide makes those messages useful by translating HTTP statuses and timeouts into recovery instructions through its example's `httpErrorMessage` function, for instance "Rate limit exceeded. Wait a minute before making more requests." Its `ApiError`, thrown when `!response.ok`, uses that text and keeps the status, so calling code can tell a 404 from a 401 or a 429.

**Shared instance.** This failure gives the client the least information. The server factory, the `createServer()` function that builds the `McpServer`, has to return a new instance on every call. If it returns one shared instance, a request that comes in while another is being served fails, and only the handler's `onerror` option learns why. Manual tests and the self-check script do not reveal the defect, because they issue requests one at a time.